For a developer's terminal login to yield a token whose `aud` claim matches a value in `audiences`, such as `api://cma-server`, the identity provider needs certain scopes. On a self-hosted Claude Managed Agents server, the administrator writes those scopes in the provider's entry under `auth.issuers`, for instance `[openid, cma-server.access]`, next to the ID of the registered application, and then restarts the servers. The scopes belong in `login_scopes`, and the application's ID belongs in `login_client_id`.